`/cold-start-interview`, a skill in the Commercial Legal plugin for Claude Cowork, runs an interview to learn how a team practices commercial contracting. From that interview it writes the team practice profile. Another skill in the same plugin draws on this profile: `/escalation-flagger` uses the escalation matrix in the practice profile to route contract issues to the right approver.